# Briefing for Code Reviewers: Callbacks in Zoom Windows Meeting SDK Apps

An app built on the Zoom Windows Meeting SDK learns two important results through callbacks, which are methods on a listener class that the SDK invokes. The authentication guide in the partner-built Zoom plugin, part of Anthropic's knowledge-work-plugins repository, has advice on both.

The first callback is `onAuthenticationReturn(AuthResult ret)`, which carries the outcome of authenticating with a JWT (JSON Web Token). To prove that it runs, the guide advises logging on its very first line, for example:

```cpp
std::cout << "*** CALLBACK RECEIVED ***" << std::endl;  // First line!
```

When that message never shows up, the guide's diagnosis is that the app needs a Windows message loop. Its own waiting code processes messages like this:

```cpp
MSG msg;
while (PeekMessage(&msg, NULL, 0, 0, PM_REMOVE)) {
    TranslateMessage(&msg);
    DispatchMessage(&msg);
}
```

This check is the third of four troubleshooting steps that the guide lists for authentication problems. Checking the JWT token comes first, and verifying the return value of `SDKAuth`, the call that submits the token, comes second. Testing the network follows as the fourth.

The second callback is `onMeetingStatusChanged`. Reviewers should look at where the code fetches meeting controllers, the audio, video and chat objects obtained through calls such as `GetMeetingChatController()`. Getting them before joining is what the guide calls a common mistake, and its instruction is emphatic: "ALWAYS wait for the `MEETING_STATUS_INMEETING` callback!" In its example, `SetupControllers()` is called from the listener's `MEETING_STATUS_INMEETING` case.